**Q: I assumed a Claude Code permission rule for writing files is `Write(src/config.json)`, named after the action. Why does it never seem to do anything?**

A path rule written as `Write(<path>)` never matches in Claude Code. Use `Edit(<path>)` instead. `Glob(<path>)` has the same problem and must be written as `Read(<path>)`.

```
Write(src/config.json)   never matches
Edit(src/config.json)    use this instead

Glob(src/config.json)    never matches
Read(src/config.json)    use this instead
```

Claude Code shows a configuration warning for either mistake, and the warning names the replacement: `Write(<path>) never matches · use Edit(<path>)` or `Glob(<path>) never matches · use Read(<path>)`. Keep the path the same and change only the tool name in front of the parentheses.